Parcel-locker support staff watch a terminal where Claude's replies scroll by, but the locker IDs it passes to the lookup tool never show up. The code prints only one kind of delta.

Streaming the Claude TypeScript SDK's beta tool runner involves two loops. The outer one yields a stream per runner iteration, and the inner `for await (const event of messageStream)` walks the events of that single iteration. Within `content_block_delta` events, answer text comes as `text_delta` in `event.delta.text`, and tool input comes as `input_json_delta` in `event.delta.partial_json`.

```typescript
for await (const event of messageStream) {
  switch (event.type) {
    case "content_block_delta":
      switch (event.delta.type) {
        case "text_delta":
          process.stdout.write(event.delta.text);
          break;
        case "input_json_delta":
          process.stdout.write(event.delta.partial_json);
          break;
      }
      break;
  }
}
```

Setting `eager_input_streaming: true` on the lookup tool makes its fragments arrive as they are generated rather than in one burst at the end.